`anthropic_beta_vault`, `anthropic_beta_vault_credential`, and `anthropic_beta_environment` manage vaults, vault credentials, and environments for Claude Managed Agents through the Anthropic Terraform provider. They work on Claude Platform on AWS and on Claude Models on Google Cloud (Anthropic managed). So do `anthropic_beta_agent` for agents, `anthropic_skill` for skills, and `anthropic_beta_memory_store` and `anthropic_beta_memory` for memory stores and memories. Both platforms also accept `anthropic_workspace`, `anthropic_external_key`, and `anthropic_telemetry_destination`. Any data sources that these ten resources have are usable too, and each `beta_` type calls a beta API.